Priya builds a reporting tool for a small logistics firm. During a run on the Claude API, the code execution tool produced a file, and she wants its bytes on her own server so that she can email it to the operations team. Her first idea was to ask for the whole thing again as plain text and paste it together.

The Claude API has a direct route: the Download File endpoint, `GET /v1/files/{file_id}/content`, returns the content of a file. Priya puts the file's ID in the path and sends the request:

```bash
curl https://api.anthropic.com/v1/files/$FILE_ID/content \
    -H 'anthropic-version: 2026-10-21' \
    -H "Authorization: Bearer $ANTHROPIC_API_KEY"
```

One limit applies. Only files generated by a tool, such as the code execution tool, can be downloaded. Priya's file qualifies because that tool created it.